**Version 1.0.0 of the Anthropic TypeScript Vertex SDK**

The Anthropic TypeScript Vertex SDK, the package that gives TypeScript apps Google Vertex support, reached version 1.0.0 on 2026-10-21. That release added support for the new API version 2026-10-21, an identifier that matches the release date. The addition was marked as a breaking change. The preceding release was 0.22.0, published on 2026-10-20.